An event-ticketing company sells its chat concierge to venues that host on different clouds, and it wants one way of finishing interrupted Claude turns wherever the concierge runs.

Resumable Messages, which resumes an unfinished turn using a token from the earlier response, is in beta (header `resumption-2026-10-08`) on the Claude API, Claude Platform on AWS, Amazon Bedrock, Microsoft Foundry, and Claude Models on Google Cloud in both its Anthropic managed and Google managed forms.

Amazon Bedrock carries the two exceptions. The feature is not offered in AWS GovCloud, whether through Amazon Bedrock or its `bedrock-runtime` route. On `bedrock-runtime`, calls must also go through InvokeModel, because Converse doesn't support it. A venue deployment written against Converse would need to move to InvokeModel to use the feature.